**Errata for a team wiki page on Claude Opus 4.8**

Four statements on our internal page were wrong. Each is quoted here with its replacement.

*Old text: "Every cloud provider needs its own model ID."*
Most do not. The plain ID `claude-opus-4-8` works on Microsoft Foundry, on Claude Models on Google Cloud in both its Google managed and Anthropic managed forms, on Claude Platform on AWS and on the Claude API. That covers five of the model's seven platforms.

*Old text: "Anything on AWS uses the Bedrock ID."*
There is no single Bedrock ID. Amazon Bedrock expects `anthropic.claude-opus-4-8`, whereas Amazon Bedrock (bedrock-runtime) expects `global.anthropic.claude-opus-4-8`. Claude Platform on AWS is a separate platform entry, and neither prefixed string is its ID.

*Old text: "Writing a prompt to the cache is billed like normal input."*
A prompt cache write on Claude Opus 4.8 carries a premium over the base input price of $5 per million tokens (MTok). The 5-minute duration costs $6.25 / MTok. The 1-hour duration costs $10 / MTok, double the base rate. Storing a 200,000-token prompt therefore costs $1.25 or $2.00, against $1.00 when it is sent as plain input.

*Old text: "Only Opus models can produce 300k tokens in a batch."*
Support spans three model families. On the Message Batches API, with the beta header `output-300k-2026-03-24`, output of up to 300k tokens is listed for Claude Haiku 5.5, for Claude Sonnet 4.6, 5 and 5.5, and for Claude Opus 4.6, 4.7, 4.8, 5 and 5.5. The header is required because the feature is in beta.